**Upgrade checklist: newer Claude models on the `bedrock-runtime` endpoint**

Amazon Bedrock serves Claude Fable 5.2 and Claude Mythos 5.2 on its `bedrock-runtime` endpoint only. Claude Opus 5.6 and Claude Sonnet 5.6 are also on that endpoint only, unless the docs add Mantle. A feature's general Bedrock status therefore does not settle what these models support, and the endpoint's own page of limits should be checked. Work through these items before switching.

1. **Remove top-level `cache_control`.** It returns a 400 on `bedrock-runtime`. Place explicit cache breakpoints instead. Prompt caching, in both 5-minute and 1-hour forms, is generally available on Bedrock as on the other Claude platforms.
2. **Check which API carries tool search.** On this endpoint tool search works through InvokeModel and not through Converse.
3. **Match the computer use tool to the model.** Claude Opus 5.6 and Claude Sonnet 5.6 reject the earlier tools and need `computer_toolset_20260801`, which requires no beta header. An integration coming from Claude Opus 5.5 or Claude Sonnet 5.5 may still send the beta `computer_20251124`, because Bedrock accepts it for those two models even though the Claude API and Google Cloud accept only the toolset. Claude Fable 5.2 and Claude Mythos 5.2 accept `computer_20251124` on Bedrock alone and also take the toolset. They reject `computer_20250124` everywhere, as does Claude Sonnet 5.5.
4. **Review compaction.** Compaction and context editing are in beta on Bedrock, but the docs list neither Claude Fable 5.2 nor Claude Mythos 5.2 there for on-demand, background or keep-tail compaction. Do not count on those modes.
5. **Treat token counting as unverified** for Claude Fable 5.2 and Claude Mythos 5.2 on Bedrock, where it is unconfirmed.